Searching a library-catalogue vendor's repositories for `skill_id` turns up only the Python prototype, although the Java, PHP and C# services attach the same expertise bundles to their agents. The developer auditing them needs each language's spelling.

Skill fields for Claude Managed Agents (beta) are named differently across the Claude SDKs:

| Field | Java | PHP | C# and Go |
| --- | --- | --- | --- |
| `skill_id` | `skillId` | `skillID` | `SkillID` |
| `display_name` | `displayName` | `displayName` | `DisplayName` |

`skill_id` identifies the skill in an agent's attachment entry, and `display_name` is the optional label set when creating a custom skill. Java and PHP agree on the label but differ in the last letter of the identifier, which matters for a case-sensitive search. C# and Go also capitalize the array and its other entry fields, writing `Skills`, `Type` and `Version` where Python has `skills`, `type` and `version`.